# Questions about a finished subagent's statistics in the Python Agent SDK

These answers concern Claude Code's built-in `Agent` tool, which launches a subagent, and its output when `status` is `"completed"`.

**Which class do I import for this output?**
None exists. The Python Agent SDK does not export built-in tool schemas as types. Read the value from `UserMessage.tool_use_result` and use Claude Code's own key names, for instance `totalDurationMs`. A nullable key described as optional or "present when" is simply absent when it doesn't apply.

**Does `totalTokens` measure the whole run?**
No. It comes from the subagent's final API request, and so does `usage`.

**How much did the subagent do?**
`totalToolUseCount` counts its tool calls, leaving out SubagentHandback calls. `toolStats` aggregates activity in keys such as `readCount`, `searchCount`, `bashCount`, `editFileCount`, `linesAdded` and `linesRemoved`. The result text is in `content`, and `agentId`, `agentType` and `prompt` identify the run.

**Which model ran?**
The call's input can request `"sonnet"`, `"opus"`, `"haiku"` or `"fable"` through `model`, and a reasoning `effort` of `"low"`, `"medium"`, `"high"`, `"xhigh"` or `"max"`. In the output, `resolvedModel` names the model that the subagent started on, which can differ from the request when `availableModels` or another override applies. It requires Claude Code v2.1.174 or later. `modelsUsed`, available from v2.1.212, is set only when the model was swapped mid-run.

**Why is `worktreePath` missing?**
That key is included when Claude Code kept the subagent's worktree. Its companion `worktreeBranch` is included when Claude Code created the worktree with git.